**How to limit personal mods with Claude Code's sec-default options**

sec-default, a mod built into Claude Code, decides at `plugin.register` which plugins the `user` tier (plugins a person installs) can load or judge. An administrator steers it through managed settings.

*Keep personal hooks modules out.* Set `allowManagedModsOnly`:

```json
{
  "pluginConfigs": {
    "cc-plugin-sec-default@builtin": {
      "options": { "allowManagedModsOnly": true }
    }
  }
}
```

While it is set, a hooks module that a person installed, named with `--plugin-dir` or keeps in their mods folder stays out. The plugin continues past the user tier with `provides.modules` emptied, except in a dev-mods folder, where it is refused whole.

*Ask before dev mods load.* While `forceHotReloadPrompt` is set, a plugin in a session's dev-mods folder is asked about, hooks module or not, unless a person already said yes to that folder there.

*Protect your own plugins.* Turn their ids on in `enabledPlugins`, or list them in `prependPlugins` or `appendPlugins`. Those plugins, and any the event marks `requiredByOrganization`, continue past the user tier: a person's mod cannot refuse or narrow them, though your prepended and appended mods still judge them. A namesake using your plugin's id escapes only the person's own judges, and `allowManagedModsOnly` still excludes its module. Plugins in `prepend`, `append` and `builtin` always pass. Any refusal covers the whole plugin.

*Keep working copies under your hooks.* While managed settings hold a `WorktreeCreate` or `WorktreeRemove` hook, `vcs.isolate`, `vcs.list`, `vcs.status` and `vcs.release` continue past the user tier, so no personal plugin makes, lists, reads or removes a working copy in place of your hooks.